During code review, a team lead sees that their coding assistant downloads a login service's description and uses the endpoints in it straight away. Nothing in the document gets inspected first.

The assistant is a Model Context Protocol (MCP) client, and in MCP's OAuth flow for HTTP-based transports it must check two values in the authorization server metadata:

```json
{
  "issuer": "https://auth.your-server.com",
  "code_challenge_methods_supported": ["S256"]
}
```

- `issuer` must be identical to the issuer identifier that was used to build the metadata URL. If it differs, the client must not use the document.
- `code_challenge_methods_supported` must be present. If it's absent, the authorization server doesn't support PKCE, the challenge-and-verifier mechanism the flow uses, and the client must refuse to proceed.

The lead should ask for both checks before the client opens a browser for the user.